**Getting a quick critique of a draft trip plan**

To have a draft plan critiqued agent-to-agent, one Managed Agent can pass its work to another that runs as a session thread. An Opus reviewer plays that second role in the road trip planner, a quickstart in anthropics/claude-quickstarts. The draft comes from the planner agent, which reaches the Windy API and the National Park Service API without ever holding either vendor's key itself.